**Pro needs usage credits where higher plans don't**

A Pro subscriber needs usage credits for a 1 million token context window on Opus 4.6 in Claude Code. Someone on an Enterprise, Max, or Ultra plan, or holding either a Team Premium or a Team Standard seat, has that window as part of the subscription. The thing being gated by plan is the model's `[1m]` variant, written `claude-opus-4-6[1m]`.